Halfway through chasing a flaky test, Diego edits his Anthropic-hosted cloud environment to raise the log level. The Claude Code cloud session he already has open keeps printing the same sparse output.

An existing session holds on to the values it last read, whether a variable was edited, added, or removed. It picks up changes only when its VM is restored or rebuilt. A restore happens when Diego sends a message after the VM paused while idle. A rebuild happens when he reopens the session after the paused VM was reclaimed.

He doesn't have to wait for either. Starting a new session gives him the new value right away, or he can ask Claude to set it on the command itself:

```text
LOG_LEVEL=trace npm test
```